**Q: My understanding is that Linked billing is all on the customer: they have a Claude organization, they click approve, done. Nothing for us to stand up?**

Two of the three requirements are yours. Linked billing, the Claude Platform OAuth (beta) feature that lets customers pay for Claude usage in your product through their own organization, needs:

1. An OAuth app, which is your product's registration with Anthropic.
2. An identity provider that issues tokens to your back end.
3. A Claude organization on the customer's side that pays Anthropic directly.

Merely having an organization doesn't satisfy the third item, because the direct payment to Anthropic is part of the condition. As a beta service, Claude Platform OAuth might not be suitable for production use.